# Decision Guide: Assigning Severity with the ib-check-deck Skill

The ib-check-deck skill, part of the Pitch Agent plugin in Anthropic's anthropics/financial-services repository, sorts every problem found in a presentation into one of three levels: Critical, Important or Minor. The questions below map a finding to its level.

**Is a number, calculation or fact wrong, or does the data contradict the story?** The issue is Critical, and Critical issues must be fixed before client delivery. Four kinds of problem fall here:
- Number mismatches across slides
- Calculation errors
- Factual inaccuracies, such as names, titles and dates
- Data contradicting the narrative

**Is the wording loose, or is a chart uncredited?** The issue is Important, the level for problems that should be fixed. It also has four kinds:
- Casual or informal language
- Vague claims without specificity
- Terminology inconsistency
- Missing chart sources

**Is the problem only in how the slide looks?** The issue is Minor, which the skill describes as polish items:
- Font or color inconsistencies
- Date format variations
- Spacing or alignment issues
- Orphaned text

Dates show how the levels separate. A date that is factually wrong is a factual inaccuracy and therefore Critical, while dates written in different formats from slide to slide are a date format variation and therefore Minor. Charts show another split. A chart whose data contradicts the narrative raises a Critical issue, whereas a chart that merely lacks its source raises an Important one.